An email from Anthropic sits in the inbox of a hotel-concierge software team. It gives a later deadline for one of the Claude models the team uses, and the project lead wants to move every no-retention task to that date.

Only part of the work can move. On Claude Platform, the steps for checking which end customers (the hotels) are eligible for zero data retention (ZDR) are normally due before ZDR is offered on the models the check covers. A later date from Anthropic changes that for the specific model it names: the steps for that model are due by the given date instead. Other covered models keep the usual order. The **Platform Zero Data Retention terms** might also need to be accepted before that date. Because accepting too early can give ZDR to ineligible hotels, the lead should read Anthropic's guidance on separating eligible traffic first.